**Q: How many `fallback` blocks per response? Always one?**

No, the count varies. A `fallback` content block marks where one model's output hands over to another's, and the beta Messages API (`POST /v1/messages`) adds one for each hop where a preceding model actually ran during this turn and declined. Suppose the requested model declines, a fallback model also declines, and a third model answers. That makes two hops, so `content` holds two `fallback` blocks. If no preceding model ran and declined in the turn, there is no boundary to mark and the response carries none.

Zero blocks doesn't prove that the requested model answered. To learn whether a fallback model served the response, look for a `fallback_message` entry in `usage.iterations`.